**Q: Our platform team runs everything on EKS. Do we still create the ECS task and execution roles for Claude apps gateway?**

No. On the Amazon EKS track of the AWS example, you don't use the ECS roles `claude-gateway-task` and `claude-gateway-execution`. An IRSA role takes their place. IRSA stands for IAM Roles for Service Accounts, the way the example binds an IAM role to the gateway on EKS.

The two policy documents carry over and both go on that IRSA role. One is the Bedrock invoke policy, which allows `bedrock:InvokeModel`, `bedrock:InvokeModelWithResponseStream` and `bedrock:CountTokens`. The other is the secrets-read policy, which allows `secretsmanager:GetSecretValue` and `secretsmanager:DescribeSecret` on the gateway's JWT secret, OIDC client secret and Postgres URL in AWS Secrets Manager.